A data engineer at a game studio is already logged in with `gcloud` and wants to check on an agent run. He started adapting a friend's AWS command and cannot work out where his project and workspace identifiers belong.

On Google Cloud (Anthropic managed), the beta Managed Agents endpoint Get Session takes both of them in the URL path, ahead of `/invoke/v1/sessions/` and the session ID:

```bash
curl https://claude.googleapis.com/v1/projects/$ANTHROPIC_GOOGLE_CLOUD_PROJECT/locations/global/workspaces/$ANTHROPIC_GOOGLE_CLOUD_WORKSPACE_ID/invoke/v1/sessions/$SESSION_ID \
    -H 'anthropic-version: 2026-10-21' \
    -H 'anthropic-beta: managed-agents-2026-04-01' \
    -H "Authorization: Bearer $(gcloud auth application-default print-access-token)"
```

The host is `claude.googleapis.com` and the location segment is `global`. Authentication is a bearer token printed by `gcloud auth application-default print-access-token`. His friend's command for Claude Platform on AWS passes the workspace ID in an `anthropic-workspace-id` header, whereas this Google Cloud call identifies the workspace through the path.